What goes into the conversation history when Claude ends its turn mid-job and returns nothing at all? Nothing should. The situation can arise on the Claude Messages API with async tools, the feature that lets a slow custom tool's result arrive in a later `tool_result` block while Claude keeps working. The application skips the reply instead of storing it in `messages`. When the job then produces a result, delivery follows the rules that apply after an omitted response. A reply of this kind, whose `content` contains no blocks, is called an empty response.